**Type identifiers at the start of a decoded `verifier_key`**

The type identifier is what comes first when the base64 part of a `verifier_key` is decoded, and the DER-encoded public key follows it. `verifier_key` is the `<origin>+<key_hash>+<base64 key>` string listed for each key of the Access Transparency transparency log (beta, Compliance API). For `ecdsa_p256_sha256` the identifier is the single byte `0x02`. For `ml_dsa_65` it is the byte `0xff` and then the text `axt.anthropic.com/ml-dsa-65`. The ECDSA string is accepted by any tlog-tiles tooling with support for ECDSA note keys, for example the Go module `github.com/transparency-dev/formats`.